**Odd one: I counted the True values in the list from `evaluate_end_to_end` and got more than the reported accuracy implies. Bug in my code?**

Probably not. This Python function in the Claude Cookbook guide "Retrieval augmented generation" reads the verdict of the judge, Claude Sonnet 5.5, from an `<is_correct>` tag. A reply without that tag raises `ValueError` and takes a fallback path:

```python
except ValueError as e:
    logging.error(f"Response parsing error: {e}")
    is_correct = "true" in response_text.lower()
    results.append(is_correct)
except Exception as e:
    logging.error(f"Unexpected error: {e}")
    results.append(False)
```

The fallback searches the whole reply for "true" and appends the outcome to `results`, but it never increments `correct_answers`, the count that accuracy is based on. Such a question can show True in the list without raising accuracy. Any other exception during judging records the question as False.